**Q: What order do messages arrive in on an MCP `events/stream`, and how do I know it ended cleanly?**

SEP-3415 (Final, created 2026-10-05) has the MCP Events extension's push stream follow the conventions of the core `subscriptions/listen` stream. For a valid subscription, a confirmation comes first: `notifications/events/active`, carrying `cursor`, `truncated` and `heartbeatMs`. Events then arrive as `notifications/events/event`. Every notification holds the subscription ID in `_meta`, and an empty result, `StreamEventsResult`, closes the stream gracefully. A confirmation looks like this:

```json
{"jsonrpc":"2.0","method":"notifications/events/active","params":{"cursor":"historyId_99840","truncated":false,"heartbeatMs":15000,"_meta":{"io.modelcontextprotocol/subscriptionId":1}}}
```

An invalid subscription gets an immediate JSON-RPC error and no stream opens. Refer to the current MCP specification for changes since the SEP was accepted.